**Q: What's the `betas` list on `anthropic_beta_skill` for, and what do I do if the API stops accepting one of the values?**

In the Anthropic Terraform provider, the optional `betas` attribute of the `anthropic_beta_skill` resource is a list of strings to send in the `anthropic-beta` header. These values are sent in addition to the provider's own `betas`, not in place of them. Changing only this list updates the resource in place, so the Claude skill isn't replaced.

If the API stops accepting a value, correct the list in your configuration and then apply with the `-refresh=false` flag:

```shell
terraform apply -refresh=false
```